After moving a trace label from the manifest to her bootstrap endpoint, a developer named Ines sees `R%26D%20Labs` in her tracing backend instead of "R&D Labs". She had copied the text across unchanged.

Claude for M365 treats the `otlp_resource_attributes` key, which labels every span and log record sent to your OpenTelemetry collector, differently by channel. In the manifest URL, percent-encode any space, `&`, `#`, `+` or `%` in a value. This value names a team, so it goes after `#`:

```text
https://pivot.claude.ai/?otlp_endpoint=https://otel-collector.example.com#otlp_resource_attributes=team.name=R%26D%20Labs
```

In a bootstrap response or an ID token claim, the add-in uses each value as written and does not percent-decode it. Ines should write the plain text there:

```json
{
  "otlp_endpoint": "https://otel-collector.example.com",
  "otlp_resource_attributes": "team.name=R&D Labs"
}
```

These channels apply to her direct-provider deployment. The add-in ignores the key when users sign in with a Claude account.